**How a subagent's block is handled**

When a hook's subagent in Claude Code decides to block an action, it returns `{ "ok": false, "reason": "..." }`, and in any other case it returns `{ "ok": true }`. The handling of a block follows the rules for a prompt hook that has `continueOnBlock: true` on that event. On `PostToolUse`, this means the reason is fed back to Claude and the turn carries on. These two shapes make up the response schema of the experimental agent hook, `type: "agent"`.